**Q: So I rewrote my worker agent's system prompt this morning, ran the team again, and the workers seem to be using the old definition. I thought the orchestrator always picked up the latest one by ID?**

It doesn't pick up changes by itself. In Claude Managed Agents (beta `managed-agents-2026-04-01`), the `predefined_agents` list, the part of the orchestrator's `multiagent` block that names the workers it can delegate to, is snapshotted when the orchestrator agent is created or updated. After you change a worker's definition, update or recreate the orchestrator so that a new snapshot is taken. While you're there, check that the orchestrator's own system prompt still describes the worker accurately, since the orchestrator can't see its workers' system prompts.